**Writing tests for a screenshot scaling helper in Python**

An application that uses Claude's `computer_toolset_20260801` toolset owns its resizing logic. The toolset accepts no display dimensions, and the Claude API answers an oversized screenshot or zoom image in a `tool_result` with a validation error instead of shrinking it. The function under test targets the earlier-model limits of 1,568 pixels on the long edge and about 1.15 megapixels in total:

```python
import math


def get_scale_factor(width, height):
    return min(
        1.0,
        1568 / max(width, height),
        math.sqrt(1_150_000 / (width * height)),
    )


assert get_scale_factor(1024, 768) == 1.0
assert round(get_scale_factor(1920, 1080), 4) == 0.7447
assert round(get_scale_factor(3440, 1440), 4) == 0.4558
```

Each assertion exercises a different argument of `min`. A 1024x768 screen already fits, so the `1.0` cap applies and the image is never upscaled. At 1920x1080 the pixel total is the tighter constraint. On the 3440x1440 ultrawide screen, the long edge decides.

A fourth test should cover the return trip. Width and height are multiplied by the scale at capture time, which turns 1920x1080 into 1429x804. Claude reports positions in the pixel space of the full-display screenshot that it received, so the handler needs the same scale and divides `x` and `y` by it. A click at (700, 400) maps to roughly (940, 537) on the real screen.

The constants belong to one of two tiers. Claude Opus 4.7 and later models, which include every model that supports `computer_toolset_20260801`, accept 2,576 pixels on the long edge and 4,784 visual tokens, or about 3.75 megapixels. For those models the helper above shrinks more than required, and sizing to the visual-token limit is the better fit.